`continue_conversation=True` is what carries a Claude Agent SDK (Python) agent from planning into execution. An agent running with `permission_mode="plan"` stops after writing its plan and performs none of it. The saved plan is reviewed first. If it is approved, a new query is sent with `continue_conversation=True`, and `permission_mode="plan"` is removed so that the agent executes the plan.